Sofia owns her company's Claude organization from Lisbon, while the Slack workspace admin, Jared, works in Vancouver. He sent her a code overnight so that she could link Slack to Claude, and by her morning it was too old to use.

A Claude Tag pairing code works once and expires 15 minutes after it is issued. Claude Tag, available on Team and Enterprise plans, is Claude working in Slack channels, and pairing it involves two roles. A Slack workspace admin sends `@Claude connect` to get the code, and a Claude Owner redeems it at `claude.ai/admin-settings/claude-tag`.

When different people hold those roles, they should arrange to be online together. Jared sends the command at the agreed time, and Sofia pastes the code right away. The request to install the Claude app is a separate matter, and an Owner should send it early because app approval can take time.